**Preparing a page that a customer contact can forward**

Suppose a customer's controller needs one page to take a pilot to their CFO. Tell Claude who will read it, and ask for a headline carrying the outcome, numbered results, a dated plan with owners, the next step and how to reach you. Point to the pilot report and your latest email thread, and have both named at the bottom. Instruct Claude to omit price, discount limits, forecast category, deal size, pipeline coverage and the names of other customers, and to reply with what you should confirm first. The finished piece is a customer one-pager.